A game-studio founder has just copied his new API key and is about to paste it into the conversation, since that seems like the quickest way to hand it over.

Anthropic's launch-your-agent skill, which guides a build on Claude Managed Agents from Claude Code, directs the key somewhere else: it never goes into the chat. The skill aims to make this step as easy as possible and tells Claude to handle it in this order:

1. Check the shell environment first. If the key is already set there, skip the ask entirely.
2. Otherwise, pre-create `my-agent/.env` with chmod 600.
3. Have the founder paste the key into that file, reached via its absolute path.

So he opens the file at the full path Claude gives him and pastes the key there. Claude keeps staging and explaining while he does it.